Counting denied and paused tool calls in a multiagent session takes an extra step: each thread's events have to be listed too. In any Claude Managed Agents (beta) session, the events to read are `agent.custom_tool_use`, `agent.mcp_tool_use`, and `agent.tool_use`. The server's denials and pauses are visible in one field on them, whose spelling depends on the SDK language:

```text
evaluated_permission
evaluatedPermission    (Java, PHP)
EvaluatedPermission    (C#, Go)
```